**Exec form for Claude Code command hooks**

Exec form is how a Claude Code command hook runs when its optional `args` list is set alongside the required `command` field. Claude Code resolves `command` as an executable on `PATH` and spawns it directly, with `args` as the argument vector. No shell is involved, so each element is one argument exactly as written. Path placeholders like `${CLAUDE_PLUGIN_ROOT}` are substituted into `command` and into each `args` element as plain strings. Set `args` whenever the hook references a path placeholder.